**Q: I searched for an `inference_hooks_config_created` event to find out when our Inference hooks were first set up, and got nowhere. What is it called?**

Creation is reported under the update type. In the activity feed of the Claude Compliance API (`GET /v1/compliance/activities`), `inference_hooks_config_updated` is recorded when the organization's Inference hooks configuration is either created or updated. Two more types cover the rest of the configuration's life. `inference_hooks_config_deleted` means the configuration was removed for the organization, and `inference_hooks_signing_secret_generated` means a request signing secret was generated for it. Any of the three can be passed to the `activity_types[]` filter:

```
GET /v1/compliance/activities?activity_types[]=inference_hooks_config_updated
```